**Re-entering a provider key after a rollback or a move**

Rolling Claude Desktop back to a version under 4.29, or carrying the app's data over to a different account or computer, means typing the provider API key in once more on a third-party (3P) deployment. The cause is encryption: where secure storage exists on the machine, keys stored through Setup are encrypted, including older ones from the following launch, and releases before 4.29 can't read them. That encryption of Setup's provider keys was listed under v4.4212.0 on 2026-10-29.